**What effort do I get if I never set it?**

*We leave effort unset on Claude Opus 5.5. Does the default move on Claude Opus 5.6, and can I skip benchmarking?*

The default stays at `medium` on both models, and both offer the same five effort levels. Benchmarking is still worth doing, because a level's name doesn't fix the amount of thinking across models. `medium` on Claude Opus 5.6 doesn't mean the same amount of thinking as `medium` on Claude Opus 5.5.

Begin at `medium`, run your own tasks at several levels, and choose from those results. No API error will flag this difference, since the settings are accepted on both models.